Rafael schedules staff for call centres in Manila and Lisbon, and he needs to know how his warehouse treats the clock times on call records before he compares busy hours.

The data plugin in Anthropic's knowledge-work-plugins repository includes the data-context-extractor skill, whose SQL dialect reference has timestamp notes for four dialects. BigQuery has `TIMESTAMP_TRUNC()` and keeps times in UTC by default. Snowflake distinguishes two types: `TIMESTAMP_NTZ`, which has no timezone, and `TIMESTAMP_TZ`, which has one. PostgreSQL/Redshift converts between time zones with `AT TIME ZONE 'UTC'`, and MySQL converts with `CONVERT_TZ()`.

What Rafael checks therefore depends on the platform. On Snowflake he looks at which of the two types the column uses, on BigQuery he expects UTC by default, and on PostgreSQL, Redshift or MySQL he uses the listed conversion syntax.